# How to confirm that Enterprise Admin Console settings reached Claude Code

The Enterprise Admin Console can administer Claude Code in the terminal and in VS Code. Once a developer signs in to your organization from Claude Code, your console settings are applied as managed settings, and model requests go to the provider or gateway on your **Connection** page. To verify this on a real computer, borrow one signed-in developer for a few minutes.

1. Ask the developer to start `claude` and run `/status` inside Claude Code.
2. Find the **Setting sources** row. It should include `Enterprise managed settings (remote)`, which is the name Claude Code gives your console settings.
3. If your connection is a cloud provider, read the **API provider** row. It should name that provider and end with `(chosen by your organization)`. If you also set a base URL, look for your address in the **Bedrock base URL** row, or in the matching row for another cloud provider.
4. If your connection is a gateway, read the **Anthropic base URL** row, which should show the gateway's address. Then scan the output to be sure that no row says your connection `isn't used`.
5. Look for a row called **Managed settings (remote)**. Its absence is normal, because Claude Code shows it only when it has something to tell you.

When the row from step 5 is present, read it in full. It gives the cause of any problem, lists the settings in your JSON that Claude Code ignored, and names the settings that run commands that Claude Code took from your JSON. It also reports when **Allow local MCP servers** is off. If it says that your connection `isn't used`, the cause is named there too.